**Where would a project's instructions and memory show up in a session transcript, if anywhere?**

Check the `text` blocks of `user` messages. In Compliance API transcripts (Claude Enterprise) from Claude Tag and the new projects experience, some text that Anthropic adds for Claude is wrapped in one of two XML-style tags:

- `<session-context nonce="...">` holds instructions and context for the session, and a project's instructions and memory are an example.
- `<system-note>` holds a note for Claude, such as how to handle the message or what changed in the session.

The first tag is the one you want. The transcript can omit some or all of the text between tags that Anthropic added, without any field marking it, so the content may be partial.